**Where does "Yes, and don't ask again" get stored?**

*Claude Code asked whether it could run a Bash command, and I picked "Yes, and don't ask again." Where did that choice go? I assumed it was only remembered until I quit.*

The choice is written to disk. When Claude requests permission for a Bash command and you select "Yes, and don't ask again", Claude Code records the approval as an `allow` rule in `.claude/settings.local.json`, the project-local settings file that affects only you in that one project. Open that file to see which commands you have approved.

The approval does not go into the shared `.claude/settings.json` that your team commits, so it changes nothing for your teammates.